The sandbox runtime (`@anthropic-ai/sandbox-runtime`, a beta research preview that can wrap Claude Code) refuses to start when its settings file exists but is empty, unreadable, or invalid. That rule holds for `~/.srt-settings.json` and for a file passed with `--settings`. The runtime also refuses to start when `--settings` points to a file that does not exist. A missing `~/.srt-settings.json` with no `--settings` flag is different, and the runtime starts anyway.